Workspaces, rate limit reports, WIF administration and legacy usage and cost reporting look like separate subjects, yet Claude Platform groups their documentation together as organization management. Each subject has a page, and a general guide and an endpoint reference complete the set. The group goes under the name Admin API, and its Usage & Cost Reports page is the one marked legacy.